A Stop hook is a piece of Claude Code configuration that can be set up to send a desktop notification when a long task completes. With one in place, an engineer can start something lengthy such as a refactor, step away, and be notified when it finishes. The Claude Code champion kit uses it as an example of a technique worth posting to a team channel, with the configuration shared in the thread.